**I ran `Get-Label` to prepare our Claude for Office rules. Some rows have a `ParentId` filled in and some don't. What does that column tell me, and which column goes in the policy?**

A non-empty `ParentId` means that the Microsoft Purview sensitivity label in that row is a sublabel. The column that goes in the policy is `Guid`: it is the value that the add-in's `access_policies` allow/deny statements match, through the `mip_label_guid` identifier. For each label you care about, note `Guid`, `DisplayName` and `ParentId`. The table with those columns comes from this command in the Purview compliance PowerShell module:

```powershell
Get-Label | Sort-Object Priority | Format-Table Priority, DisplayName, Name, Guid, ParentId
```